Clients first, then running sessions, then your own workers: that is how activity winds down before self-hosted Claude Managed Agents is switched to its previous release. You stop the clients, you let in-progress sessions complete where possible, and you shut down whichever workers you launched yourself. Schedule downtime for this, because the service is out while the switch happens. The rollback method that begins this way is the redeploy of the old release.